"Make it feel like this" is an instruction to send to Claude together with an uploaded screenshot of an app the person loves. The picture acts as a quick reference for the look of the interactive tool that Claude is building. Compared with describing an aesthetic from scratch, the screenshot and this short phrase give Claude more to work with.